**Q: I remember Claude Code telling me to retry or install the Claude GitHub App when a cloud session wouldn't start. Is that the cure when I have no GitHub account linked?**

No. Neither retrying nor installing the app connects a GitHub account to your Claude account. The advice you remember comes from versions before v2.1.268, which reported a missing GitHub connection as a temporary failure of the Claude GitHub App check and suggested those two steps.

From v2.1.268, starting a cloud session from a local repository without a connection gives "GitHub isn't connected to your Claude account, so this repository can't be cloned in the cloud." Run `/web-setup` or connect at https://claude.ai/connect-github, then rerun the command a minute later.